**Q: Server on `vertex` rejects my request whenever I include `inferenceGeo` (PHP SDK, self-hosted Claude Managed Agents). Wrong spelling?**

The spelling is right for PHP and Java. The field is `InferenceGeo` in C# and Go, and `inference_geo` elsewhere. The provider is the cause: pinning the region where inference runs works only with `anthropic`, and a server on any other provider refuses requests that set the field. Drop it from your request.

Agents that pinned a region before the server moved off `anthropic` behave differently. They keep running and still show the region, but the server ignores it without warning. For that reason, anyone planning to leave `anthropic` should first confirm that the new provider runs in the region their agents pin.